After a weather tool produces "Morning fog, then sun. High of 64°F, wind 15 mph.", that text has to reach Claude in the next Messages API request. It goes in a `user` message rather than the assistant message that holds the call, wrapped in a content block whose type is `tool_result`.

```json
{"role": "user", "content": [{"type": "tool_result", "tool_use_id": "toolu_01T1x1fJ34qAmk2tNTrN7Up6", "content": "Morning fog, then sun. High of 64°F, wind 15 mph."}]}
```